**Design note: working with two releases during a Docker Compose upgrade**

An upgrade of self-hosted Claude Managed Agents from 0.17.0 or earlier involves an old and a new release, each with its own Compose directory. Several tasks depend on which one they touch.

**Agent token rules cover both releases.** In a service that verifies agent tokens, a rule that has to use `sub` matches its current value and the new format, which ends with `/issuers/<tenant>/agent/<agent-id>` (`<tenant>` is normally `default`). The `nbf` claim, 15 seconds before `iat`, comes only from the new release, so it can't be mandatory while a rollback is possible. Lifetime limits count from `iat`.

**The server API key goes in both files.** When the sample key is replaced, `CMA_SERVER__API_KEY` is set in the old and the new `.env`. The restart, `docker compose up -d`, runs in the running release's directory. Clients then get the key, and they and your own workers are started again. The terminal for this job needs preparation:

- Run `unset ANTHROPIC_BASE_URL ANTHROPIC_API_KEY ANTHROPIC_AUTH_TOKEN`, or the server receives those values and makes model calls with them.
- With extra Compose files, list every file, `docker-compose.yml` and any `docker-compose.override.yml` included, as in `export COMPOSE_FILE=docker-compose.yml:docker-compose.egress.yml`.
- Export a custom project name as `COMPOSE_PROJECT_NAME`.

**The worker token signing key is deleted from the old directory.** This applies after rotating a possibly leaked encryption key. Right after the database backup, run `docker compose stop cma-server` (`cma-onprem` on 0.15.0 or earlier), then:

```bash
echo "DELETE FROM store_config WHERE key = 'worker_token_key';" \
 | docker compose exec -T postgres sh -c 'psql -U "$POSTGRES_USER" -d "$POSTGRES_DB"'
```

A stack that's already upgraded stops running work first, uses the running stack's directory throughout, and then starts the new release again.